**Design note: a request log for Claude calls**

*Goal.* Record one row for each Messages API response so that we can see token use and spot refusals.

*The call being logged.* Our Python SDK service passes a model, a token limit and the messages:

```python
message = anthropic.Anthropic().messages.create(
    model="claude-opus-5-6",
    max_tokens=1024,
    messages=[{"role": "user", "content": "Hello, Claude"}],
)
```

*Columns.* We store the response's `id` (such as `msg_01XFDUDYJgAACzvnptvVoYEL`), `model`, `stop_reason` (such as `"end_turn"`), `stop_sequence` (which can be `null`), and both counts under `usage`: `input_tokens` and `output_tokens`. The response also carries `type: "message"`, `role: "assistant"` and the `content` array of blocks, which this log skips.

*Refusals.* When `stop_reason` is `"refusal"`, the response includes an extra `stop_details` object that identifies the policy category behind the refusal. This holds on every model, so one nullable column covers it with no per-model branching.

*Allowed values for our `model` setting.* We validate configuration against the models the Messages API supports:

- Version 5 family: `claude-fable-5`, `claude-fable-5-1`, `claude-fable-5-2`, `claude-mythos-5`, `claude-mythos-5-1`, `claude-mythos-5-2`, `claude-opus-5`, `claude-opus-5-5`, `claude-opus-5-6`, `claude-sonnet-5`, `claude-sonnet-5-5`, `claude-sonnet-5-6`, `claude-haiku-5-5`
- Version 4 family: `claude-opus-4-5-20251101`, `claude-opus-4-6`, `claude-opus-4-7`, `claude-opus-4-8`, `claude-sonnet-4-6`, `claude-haiku-4-5-20251001`
- Preview: `claude-mythos-preview`

A setting outside this list fails at startup, before any request is made.